**Changing an assistant's tools partway through a conversation**

Yuki develops a travel-booking assistant in C#. Once a customer picks a flight, the assistant should gain a payment tool and lose the search tool, and she currently restarts the conversation to swap them.

Two releases of the Anthropic C# SDK address this. Version 12.39.0 (2026-07-24) added tool addition/removal blocks and `tool_change` events. Version 12.40.0 (2026-08-07) then added the `mid-conversation-tool-changes-2026-07-01` beta. Yuki upgrades to 12.40.0 or later to have the blocks, the events and that beta value in her SDK, and she treats mid-conversation tool changes as a beta capability.

Version 12.39.0 also extended fallbacks: it expanded the client-side fallback credit token types and added a default option for server-side fallbacks.